# Decision guide: should a PDF application on Amazon Bedrock enable Claude's citations?

Citations are data that Claude returns with an answer to show where in a document the information came from. The questions below help decide whether a PDF-based application that uses Claude on Amazon Bedrock should request them.

**Is the setting professional, academic or research-oriented?** Citations are particularly valuable in these contexts, where accuracy and attribution to a source are critical. They replace black-box answers with the behavior of a transparent research assistant whose work is on display.

**Will users want to check answers themselves?** Verification is the first benefit: with a citation in hand, a user can go back to the document and confirm what Claude said.

**Does adoption depend on users believing the output?** Confidence is the second benefit, since knowing the origin of a statement builds trust in AI responses.

**Might someone need to review how an answer was reached?** Citations provide transparency by making the reasoning process visible and auditable.

**Does careful extraction matter?** Accuracy is the fourth benefit, because citations encourage more careful extraction of information.

**What does the change cost in code?** On the request side it is one parameter. In Python, adding `"citations": {"enabled": True}` to the `document` dictionary that describes the PDF tells Claude to track where it finds information and include citation data. The response side deserves more planning, because its structure changes significantly. The reply is no longer just text; it consists of text parts with the usual content plus citations content parts, which are structured data linking statements to source locations. The application should be ready to read both kinds.